An art teacher types "give me a lesson on color" into an AI chat and receives something that doesn't suit his class. He tries again with similar wording and wonders what skill he is missing.

The skill is Description, one of four competencies in the 4D Framework for AI Fluency from Claude Academy's AI Fluency for K-12 Educators course. Description is how you communicate effectively with AI systems. It closely resembles lesson planning, so he can define the output he wants, the steps involved and the criteria for success, then put those into his request. Description belongs to the Description-Discernment loop, which guides effective day-to-day interactions with AI. After describing the task, he uses its partner competency, Discernment, to critically evaluate what the AI returns.